**Lovable says "Powered by Claude." My understanding is that Claude helps with the planning stage, before anything gets built. Is that right?**

Yes. Lovable, an app building platform listed in the Claude Marketplace, has a chat mode, and that is the place where users plan their projects before they start creating them. According to the listing, Claude's contribution there is reasoning. The exact wording is "Claude brings reasoning to Lovable's chat mode, where users plan projects before creating." So when you talk through a project in Lovable's chat mode ahead of building the app or website, Claude is what supplies the reasoning in that planning conversation.